**The four web search options in Claude Desktop on 3P**

Claude Desktop on third-party (3P) offers four web search options:

- **Provider-native search** uses the inference provider's backend and needs no Claude Desktop setting.
- **Built-in search** is configured in `managedMcpServers`. It suits Amazon Bedrock, a custom gateway, or any provider when the administrator wants to choose the backend: Brave, Tavily, Exa, or their own server.
- **Gateway-side search** is set in the gateway's configuration and suits a custom gateway that is already running.
- **A remote search MCP** is also configured in `managedMcpServers`. It suits a search MCP that is already running, or Amazon Bedrock AgentCore.